# The Delegate's Role in Joining a Zoom Video SDK Session

A Windows C++ application built on the Zoom Video SDK learns about session events through a delegate. This is a class that implements the interface `IZoomVideoSDKDelegate`, and each of its methods is a callback for one kind of event. The interface is large: it contains more than 80 pure virtual methods. A delegate class cannot pick among them, because every one must be implemented, although an implementation may be empty.

The Session Join Pattern example, part of the Windows Video SDK skill in the partner-built Zoom plugin in anthropics/knowledge-work-plugins, shows both kinds of method. Most of its overrides have empty bodies, and a few do real work. One of the working methods is `onSessionJoin()`, where the example connects audio through the audio helper of the SDK object `g_sdk`:

```cpp
void onSessionJoin() override {
    g_sdk->getAudioHelper()->startAudio();
}

void onProxyDetectComplete() override {}
```

Audio connection falls to the callback because of how the join is configured. Before joining, the example turns off the connect option and turns on the mute option in the session context:

```cpp
context.audioOption.connect = false;
context.audioOption.mute = true;
```

Five steps make up the whole pattern as the example summarizes it. The application initializes the SDK, adds the delegate, joins with `audioOption.connect = false`, runs the Windows message loop, and connects audio in `onSessionJoin`. The delegate figures in two of these: it is added in the second step, and its `onSessionJoin` method performs the fifth.